**Q: My Claude chats keep hitting length limits, and I have a lot of services connected. Anything I can change?**

Switch the conversation's Tool access setting to **On demand**. It's the recommended mode when conversations are hitting length limits, and it's best for large connector libraries, meaning 10 or more connected services. Each connector takes up conversation space, and On demand holds off on loading them until Claude has searched for the ones most relevant to your request. Only those get loaded. Expect one trade-off: Claude may take an extra step to find the right connector before using it.